Before the season opens, a ski resort's developer has time for one upgrade to the guest-message router, which runs on the Claude API with `claude-haiku-5-5`. Standard prompt engineering and guardrail work is done, and colleagues are proposing three different projects.

The choice depends on the problem. With 20+ intent categories, a taxonomic hierarchy fits: categories are arranged in a tree with classifiers at every level. With highly variable tickets, a vector database fits, using similarity search to retrieve the most relevant examples for each message. With expected edge cases, such as indirect requests, emotional messages or several issues at once, explicit instructions or examples in the prompt fit. All three are additional strategies for complex scenarios, beyond standard prompt engineering techniques and guardrail strategies. A resort with nine categories and errors clustered on multi-issue messages would pick the third.